# Worked example: piloting the unified Claude experience through a role

Priya is an Owner of a Claude Enterprise organization. She wants 30 analysts to try Chat and Cowork unified, the setting for the experience that merges chat and Cowork into one conversation.

**Review.** Her security team looks at two components it already knows, as most teams do: Claude chat and Cowork in the cloud. The team had begun reviewing Cowork in the cloud earlier, and that work carries over.

**Pilot group.** The company has no sandbox organization, which would be the other recommended starting point, so Priya pilots through a custom role. She opens the role's Capabilities, turns on Chat and Cowork unified, and assigns the role to the analysts. SCIM syncs the membership, which lets her add later waves the same way.

**Everyone else.** Built-in roles, and roles on "All capabilities" or "All generally available", can't be cleared when the organization setting goes on. Priya moves those users to other roles beforehand; otherwise they would get the experience too.

**Launch.** After reviewing the network egress, connector, sharing and Computer access settings, she turns on the organization setting and clears every role she can except the pilot role in the list that appears. She then monitors usage and gathers feedback for two to four weeks before expanding in waves.

**The December date.** Because Priya set the organization setting herself, the change on December 8, 2026 doesn't apply to her organization. Had it been left on by default, the experience would turn on that day for every custom role with both Chat and code execution selected, including roles where an admin had turned it off. Admins could then turn it off again role by role.